**Troubleshooting: a Claude Code release-gate hook blocks a release**

These entries cover a bash release gate registered as a PreToolUse command hook, a script that Claude Code runs before an MCP `release` call and that answers allow, ask or deny.

**Every release is blocked on a Windows machine.** Outside WSL, the bash script can't start on Windows. A hook entry with `"onFailure": "block"` tells Claude Code to block whenever the script can't start or times out, so all releases stop. The setting itself needs Claude Code 2.1.295 or later.

**The message says jq failed.** The gate is failing closed on purpose. Exit code 2 from a PreToolUse script blocks the call, and the script uses it when `jq` is missing or returns an error:

```bash
jq=/usr/bin/jq
fail() {
  echo "Release gate: jq failed, so this release is blocked. Tell the platform team." >&2
  exit 2
}
```

Check `/usr/bin/jq` specifically. A copy found earlier on PATH is never used.

**Staging works in a session but is denied in the pipeline.** An ask has nobody to answer it in a non-interactive run, so Claude Code denies the call. Allow pipeline releases from main, where the approved merge already is the approval:

```bash
[ "$GITHUB_REF" = "refs/heads/main" ] && decide allow "pipeline release from main"
```

Here `decide` is the script's helper that prints the decision. Setting `GITHUB_REF` manually in a session bypasses only the prompt that engineer would have answered anyway.

**A denial leaves the engineer with no next step.** The `permissionDecisionReason` on a deny is shown to Claude, whereas on an ask it is shown to the person. Put both the cause and the route in the deny text, such as opening a change ticket and calling `release` again with its number, so that Claude can pass it on.